**Our EDR blocked `claude-make-data-folder.exe` on a few PCs. If I allow it now, will Claude Desktop move those users' data to the normal spot?**

It won't. In Claude Desktop 7.37095.0 or later, on Windows 10 version 21H2 or later and Windows Server 2022 (except with the Microsoft Store package), this program creates the application-data directory for a user with no data yet. When endpoint security software blocks it, Claude Desktop opens anyway and stores that user's data inside the app package, under:

```
%LOCALAPPDATA%\Packages\Claude_pzs8sxrjxfjjc\
```

The data stays there even if you allow the program afterward.